Every few minutes a scheduled PHP script updates a status page for a museum's catalogue-writing agent. Holding a connection open makes no sense for a script that starts, looks and exits, so the developer wants a simple way to see what the agent has done so far.

Claude Managed Agents lets you poll a session's events in place of streaming them. In the PHP SDK, call `list()` on `$client->beta->sessions->events` with the session ID and iterate `pagingEachItem()`, which yields the events one at a time. Each one has fields such as `$event->type` and `$event->id`.

```php
foreach ($client->beta->sessions->events->list($session->id)->pagingEachItem() as $event) {
    echo "{$event->type}: {$event->id}\n";
}
```

This call uses the default client. The streaming Guzzle transporter is for `streamStream()` calls, so a polling script does not need to set it up.